**The Slack page governs Claude Tag in multi-workspace channels**

The **Slack** page in Claude Tag's admin settings holds access and settings that apply in every workspace. In a channel shared across several Slack workspaces that all belong to one Claude organization, that page is the only configuration Claude uses. Anything added at a narrower level, whether to a workspace or to the shared channel itself, doesn't apply there. That covers bundles, access, instructions, and memory.